**Q: We're planning a launch on the Claude API, so I'm wondering: did n8n get any help from Anthropic when it built its workflow assistant?**

It did, in two ways described in the Claude customer case study on n8n. While the team was developing the AI Workflow Builder, n8n's chat-based tool for creating and debugging workflows, Claude's documentation helped with specifics such as prompt caching. Anthropic's team also reviewed n8n's implementation. The purpose of that review was to ensure the launch went smoothly from a rate-limiting perspective.